**Our Idira SWA trust domain issues tokens good for two hours. I figured the Claude API accepts any unexpired token. Is that right?**

That assumption doesn't hold. By default, Anthropic rejects a JWT-SVID (the JSON Web Token that Idira Secure Workload Access issues to carry a workload's SPIFFE ID) when it lasts longer than `3600` seconds. A two-hour token lasts 7200 seconds, which is over that limit.

The setting to change is `jwt.token_ttl` on the SWA trust domain. Set it to `3600` seconds or less before using the trust domain with Workload Identity Federation. In the file-based setup the shorter lifetime needs no application code, because spiffe-helper replaces the token file ahead of expiry.